A developer building a used-car price comparison site reads that Claude can run code to weed out irrelevant internet results. They assume that a second tool for running code must be declared, and start hunting for its definition.

No second tool is needed. The feature is dynamic filtering in the Claude web search tool, and it runs search from inside code execution. On `web_search_20260209` and later, the tool's `allowed_callers` field, which controls whether Claude calls search directly or from code execution, defaults to `["code_execution_20260120"]`. When dynamic filtering runs, the API automatically provisions the code execution that the request needs.

A Messages API request on a supporting model (Claude 4.6 and later, or Claude Mythos Preview) therefore lists only web search in `tools`, as in this JSON entry:

```json
{"type": "web_search_20260209", "name": "web_search"}
```